Schema version tracking for compliance or audit purposes is not served by a flattened CSV alone, because top-level ASM metadata is intentionally dropped so that the table stays focused on experimental data. What gets dropped includes root-level fields lying outside the technique aggregate document and `$asm.manifest`, with its model version and schema URIs. Two remedies are suggested for anyone with that need: store the original ASM JSON next to the CSV, or change the script to add the fields. This advice comes from the flattening guide of the instrument-data-to-allotrope skill in Anthropic's Bio-Research plugin.